AI agents need access to Contentful spaces before they can carry out content management operations there. One app is meant to supply that access: in the words of its Claude marketplace listing, it "makes your Contentful spaces accessible to AI agents, enabling them to perform content management operations." That app is the Contentful Remote MCP App, presented under the plugin name Contentful MCP.